**Cache headers and live agreement for a hosted Server Card**

A host serving a Server Card, the JSON document describing a remote MCP server, is checked for three caching behaviors: `Cache-Control` set to `public, max-age=3600`, an `ETag` on the response, and `304` in answer to an `If-None-Match` revalidation. The MCP Inspector web client (since 2.21.0) reports these under **Caching** in its hosting checks. Whether the card agrees with the running server is a separate question that needs a live connection. The group covering it is skipped if there is none, and its name is **Consistency**.